Seeing **Custom tier** in the Claude Console could suggest uncapped spending, since the Claude API's Custom tier has no monthly spend cap. On Claude Platform on AWS and on Claude Models on Google Cloud (Anthropic managed), that conclusion would be wrong, because every organization there is shown that label. The monthly spend caps of the Start, Build and Scale tiers still apply on both platforms, while the way spend is counted and the way the cap is raised are platform-specific.